I keep seeing IronFlock mentioned as something Claude can hook into. Is that a real integration, and how do you actually log in to it?

IronFlock is listed as a plugin in the Claude marketplace. Its job is to connect Claude to IronFlock in the cloud, and the connection is made through browser sign-in. If you are trying to reach a local IronFlock installation, that direct connection is handled by a separate, optional plugin called IronFlock Appliance.